Educators looking for the lesson on the 4D Framework will find it early in Claude Academy's 10-lesson course "AI Fluency for pK–12 Educators". The lesson titled "The 4D Framework" comes after "Welcome to AI Fluency for educators" and directly before the short lesson "Explore!". These three lessons together make up the introductory portion of the course, which carries the heading "Introduction and AI Fluency framework".